The **Group mappings** page in Claude for Government is where an administrator maps a group to a seat tier. Release 2026.12.02.1 added a warning to this page for the case where the chosen seat tier has fewer free seats than the group has members. Mapping a group of 50 members to a tier with 30 free seats, for example, brings up the warning.